**Q: I was planning to use users' email addresses as session IDs for the claude-cookbooks research-agent server. Any string works there, doesn't it?**

It doesn't. The hosting server in `claude_agent_sdk/hosting/` requires the `session_id` in `POST /sessions/{session_id}/messages` to match this regular expression:

```
^[A-Za-z0-9][A-Za-z0-9_-]{0,63}$
```

In words, the first character must be a letter or digit, and up to 63 more characters may follow, each a letter, digit, underscore or hyphen. That makes 64 characters the maximum length. An email address fails because `@` and `.` are outside the allowed set, and an ID such as `_draft` fails because it starts with an underscore. An ID like `user-42_a` passes. The server answers any invalid `session_id` with a 400.